In the anthropic-sdk-typescript repository, `src/lib/` and `examples/` are hand-written, and the code generator never touches them. The generator's own files have custom code mixed in, including `src/client.ts` and files under `src/core/`, `src/internal/`, and `src/resources/`. The repository's contributor guide, `CLAUDE.md`, also records that the version lives in three files: `package.json`, `src/version.ts`, and `.version-manifest.json`.